The Claude API web search tool is metered per search. Each search is one billed use, no matter how many results come back, so a search with many results and a search with few add the same amount to the search fee of $10 USD per 1,000 searches. A search that fails with an error is not billed.